After answering a round of questions about his investigational drug, a physician investigator wants to know where his answers ended up and whether later parts of the protocol work will draw on them.

He is using the clinical-trial-protocol skill from Anthropic's anthropics/healthcare GitHub repository, which generates preliminary clinical trial protocols for medical devices or drugs. Its initialization step collects information about the intervention and writes it to one output file:

```
waypoints/intervention_metadata.json
```

This is a JSON file of about 1KB. The skill calls it a waypoint file, and it holds the intervention metadata that all subsequent steps use. His description of the drug, its indication and its target population are therefore kept in that file, and the steps that follow, beginning with Step 1 (Research Similar Protocols), work from it. To check what was recorded, he can open the file in the `waypoints` folder.